A biotech startup keeps everything on Google Cloud, and Nikhil, its only infrastructure engineer, has been asked to make the team's desktop assistant run through the company's existing cloud project.

Claude Desktop can be configured for Vertex AI with managed configuration keys. The baseline set, listed under v1.3036.0 (2026-04-16), included seven of them, all strings. `inferenceVertexProjectId` and `inferenceVertexRegion` name the GCP project ID and the GCP region. `inferenceVertexCredentialsFile` gives the GCP credentials file path. Three keys describe OAuth: `inferenceVertexOAuthClientId`, `inferenceVertexOAuthClientSecret` and `inferenceVertexOAuthScopes`. The last, `inferenceVertexBaseUrl`, sets the Vertex AI base URL.

Nikhil deploys these MDM key names through a plist or the registry, starting with the project and region and then adding the credential details. He notes that `inferenceVertexOAuthScopes` is a single string and not an array, despite its plural name.